`size`, `mimeType` and `digest` describe the file in a Claude connector's download target, part of the experimental `io.modelcontextprotocol/files` extension. State the exact `size` and the real `mimeType`. Add `digest` if you have it: the SHA-256 of the whole file, in base64url with no padding. The download fails if the bytes don't match `size` or `digest`.

```json
"mimeType": "text/csv",
"size": 20971520,
"digest": {
  "algorithm": "sha-256",
  "value": "Oc8Nw8lkNGMsrnY87ttPsxM_LQMU2sEeeLbd6zmwGmI"
}
```